**Identities that stay off the bypass list**

Two identities should not appear on the bypass list of a GitHub ruleset that requires reviews. One is the Claude GitHub App, which on GitHub Enterprise Server means the app created by the organization itself. The other is a runner's git identity, which matters when the work runs in a self-hosted environment. An admin checks for both while preparing a repository for PR Steward, Claude's feature for pushing fixes to pull requests, and does so before turning it on.